Where possible, advanced helpers in a Zoom Video SDK React Native app should sit behind capability checks; helpers are the wrapper's modules, exposed by `useZoom()` or the handler. The return codes that helpers give back should be treated as versioned contracts, and the logic that handles events should be centralized. All three recommendations come from the SDK Architecture Pattern guide in the Zoom plugin, which is partner-built for Claude and sits in Anthropic's knowledge-work-plugins repository on GitHub.